**Q: I log token counts for every Claude API call. What do I read when a request compacts and then answers? Is there a breakdown?**

There is, in `usage.iterations`. A request that compacts before it answers, as happens with threshold compaction (beta `compact-2026-01-12`) on the turn that crosses the token limit, makes two passes. The response's `usage.iterations` lists the token usage of each pass. In Python, with `m` as the response message, you can read the passes when they are present and fall back to the overall usage otherwise:

```python
passes = getattr(m.usage, "iterations", None) or [m.usage]
```

To track the largest prompt a turn sent, add up the input, cache read and cache write tokens for each pass and take the maximum.